**Q: I'm new to Claude Managed Agents. My Python client asks the agent to deploy a branch with a slow custom tool and to draft a release note meanwhile. What should I see in the terminal?**

Expect the text of the agent's messages. With async tools in Claude Managed Agents (beta, header `managed-agents-2026-04-01`), this client prints each text block as an `agent.message` event comes through the session's event stream:

```python
for event in stream:
    match event.type:
        case "agent.message":
            for block in event.content:
                if block.type == "text":
                    print(block.text)
```

Those messages usually include the release note draft and a report of how the deploy went. Neither the phrasing nor the sequence is fixed, so two runs can read differently and can show the draft and the deploy outcome in a different order.